# Design note: when Claude Code re-reads mTLS files

Claude Code supports mutual TLS (mTLS), in which it presents a client certificate and private key read from files on disk. It has no file watcher for them. Replacing the files causes nothing to happen at that moment, and the files are instead read on three occasions:

1. At startup.
2. Each time Claude Code applies settings, such as when an organization changes the `env` block in managed settings mid-session.
3. In v2.1.232 and later, after an API request fails with a connection-level error, such as a connection reset or TLS handshake error.

In a running session, the new pair therefore first appears either on the retry that follows a qualifying failure or on the next request after settings are applied, whichever happens sooner.

A re-read can land while a rotation is only partly written. Claude Code might, for instance, find a certificate and a key that don't match each other. It then stays on the previous pair and reads the files again at the next failure.

The third trigger can be switched off:

```bash
export CLAUDE_CODE_DISABLE_MTLS_RELOAD_ON_STALE_CONNECTION=1
```

With that set, rotated files are picked up only when Claude Code next applies settings or next starts.

Schedule the swap ahead of the current pair's expiry. If the old files are still in place after they expire, Claude Code loads an already-expired pair at the next startup.